# Troubleshooting: a delegating agent still uses the old version of another agent

**Applies to:** Claude Managed Agents (beta, header `managed-agents-2026-04-01`), agents with a `multiagent` block.

**Symptom.** You edited a reviewer agent's system prompt. A lead agent, which names the reviewer in the `predefined_agents` list under `subagents` or `workflows`, keeps delegating to the earlier configuration.

**Cause.** An update to the reviewer touches only the reviewer. Agents that list it go on pointing at the version they already had. That version is fixed at two moments: when the listing agent is created, and each time an update to the listing agent contains that list. Leaving `version` off the reference doesn't make it track changes. It resolves to whichever version is newest at that instant and stays there.

**Check first.** Confirm that the reviewer really has a newer version. Listing versions returns the complete history in pages, and the Python SDK can walk through all of them. Here `agent` is the reviewer:

```python
for version in client.beta.agents.versions.list(agent.id):
    print(f"Version {version.version}: {version.updated_at.isoformat()}")
```

**Fix.** Update the lead agent so that its list references the new version. The update has to include the `predefined_agents` list, because an update to other fields alone, such as `description`, leaves the reference where it was.

**Pitfall while fixing.** Even when the stored block and your update are both `multiagent_20261001` and are merged, the list itself is not merged. The `predefined_agents` list you send overwrites the stored one, so include every agent the lead should still delegate to. Likewise, sending a setting with a new `type`, such as `{"type": "disabled"}`, replaces that setting, and the fields you leave out take default values.